**Q: What information should I have ready for the PagerDuty connect form in Claude Tag? I'd like to gather it all before I start.**

There are only two fields to fill. "Claude's API key" takes the API key you generated in PagerDuty, ideally a general-access read-only key. "Allowed websites" comes preset to `api.pagerduty.com`, so most admins have nothing to type there.

The one exception concerns region: PagerDuty accounts on the EU service region use `api.eu.pagerduty.com` in place of the preset host. The form may also show a box to include the PagerDuty plugin, which you should leave selected. In practice, the key and your account's service region are what you need at hand.